**Q: My `run_in_terminal` call was refused as "unread" under `hipaa-default`. What triggers that?**

A: In Claude Code's `hipaa-default` mod, unread means the call could not be matched against the deny rules. Where a deny names `Bash`, `PowerShell`, `Read` or `Edit`, the call is refused as unread on Windows, where the line cannot be parsed, and where a word is known only as it runs. Where a deny names `Read` or `Edit`, it is also refused where the folder is not known (as with `tab_id`), where the line holds a `~` or a `$`, and where a path cannot be judged. At a start where `--disallowedTools` does not count as managed, an entry of it that names a path is matched and makes nothing unread.